`selectLine` belongs to the comment system of the playground skill's diff review template in anthropics/claude-plugins-official. Every diff line gets a unique identifier, and the `comments` object maps each lineId to its comment text. The function deselects the previous line and closes the active comment box, then selects the new line and activates its box.

```javascript
const comments = {}; // { lineId: commentText }

function selectLine(lineId, lineEl) {
  // Deselect previous
  document.querySelectorAll('.diff-line.selected').forEach(el =>
    el.classList.remove('selected'));
  document.querySelectorAll('.comment-box.active').forEach(el =>
    el.classList.remove('active'));

  // Select new
  lineEl.classList.add('selected');
  document.getElementById(`comment-box-${lineId}`).classList.add('active');
}
```